**When a task-enabled MCP tool call returns `inputRequests` instead of a task ID**

A client may attach task metadata to a tool call and get back `inputRequests`, a list of information the server needs, with no task created. That reply ends the first request. To continue, the client issues a fresh tool call, unconnected to the first, carrying its answers in `inputResponses` along with the task metadata again. The server now answers with a task ID, and further interaction happens only through the Tasks API. Multi Round-Trip Requests, Model Context Protocol SEP-2322 (created 2026-02-03, Final, a historical record), describes this as switching from the ephemeral workflow to the persistent one.